A site reliability engineer, Anika, uses automation to drop one settings file onto every Linux workstation. The file for Claude Desktop set an update policy, and she appended a key introduced in a newer release. Workstations that hadn't updated came up without the inference provider that users had configured in the app.

The file is `/etc/claude-desktop/managed-settings.json`. On Linux, a key there that the installed Claude Desktop version doesn't recognize turns off the settings from the in-app configuration window, the Enterprise Admin Console, or a bootstrap server, including the connection. This happens when the file holds no other key, or holds only app-behavior keys, such as those for update policy, restart timing, and network proxy.

Anika's file had only app-behavior keys beside the new one. She should add the new key to a device's file only after that device updates.